A repository of 60 GB is too large for Anthropic's continuous vulnerability scanning, while one of 40 GB falls within the size limit. The cutoff is 50 GB: anything over it is unsupported in Claude Security, the beta capability for Enterprise plans that scans code from GitHub and other Git providers and tracks each finding until it is fixed.